Tango is a plugin listed in the Claude marketplace, the catalog on claude.com of plugins that can be added to Claude. Its subject is US government contracting data, and its listing sums up the job in a single line: "Search for US Government Contracting Data." The listing page, at claude.com/marketplace/plugins/tango, carries an "Add to Claude" link for users who want to connect it.